A client that needs to see when subagents begin and finish, and to notice blocking events like a tool permission request, can follow a single stream in Claude Managed Agents (beta). That stream summarizes every thread and leaves out the complete detail of subagent work, which you examine in the individual session threads. Its path is `/v1/sessions/{session_id}/events/stream`, and this session-level event stream is considered the primary thread.